**Who Does What When Testing the Compliance API**

Sandbox work for the Compliance API is split between two roles, and each role opens a different amount of the API.

**The Claude Console organization admin** can run a test of the Activity Feed, the log of organization events, without any Claude Enterprise organization. The admin turns on the Compliance API in a standalone Claude Console test organization and queries the feed with a newly created Admin API key. The organization has to be eligible. It does not qualify for self-service enablement if its Compliance page, `platform.claude.com/data-controls/compliance`, returns a page-not-found error or omits the **Compliance API** section.

**The Claude Enterprise primary owner** is needed once the test covers all endpoints. That setup places a Claude Enterprise sandbox organization and a Claude Console organization beneath one parent, and the primary owner performs the link. After signing in to claude.ai, the owner opens the Organization and access page under **Organization settings** and uses **Merge organizations**. Two things must be true for this section to show: the organization has a parent organization, and it has a verified domain. A hybrid deployment hides it, as does a parent enrolled in Centralized Management.

After linking, two keys divide the testing:

| Key | What it exercises in the sandbox |
| --- | --- |
| Admin API key | Activity Feed |
| Compliance Access Key | Chat, file, project, and session endpoints |

No special path exists for test organizations, which are enabled in the same way as production ones.